**Giving a Claude Code subagent the whole conversation**

When a spawned agent should start with everything said so far, Claude Code can hand it the entire conversation and the prompt cache. This inheritance is called subagent forking, and it became the default-on behavior in release 2.1.232. From that version, interactive sessions also sent non-teammate agent spawns to the background unless told otherwise. The subagent type that receives the inherited conversation and cache is written as follows:

```
subagent_type: "fork"
```